The competitive-brief skill in Anthropic's product-management plugin describes win/loss analysis as "the most actionable competitive intelligence" and says it reveals why deals are actually won and lost. The skill lists four data sources. CRM notes from the sales team are available immediately but biased. Customer interviews held shortly after the decision are the most valuable and least biased. Churned customer surveys or exit interviews, and prospect surveys for lost deals, complete the list.